**Testing schema mismatch handling with an unsatisfiable schema**

To exercise code that handles a structured outputs failure on the Claude API, use a schema that nothing can satisfy. Below, the required `next` property refers back to the root, so every object needs another inside it.

```json
{"type": "object", "properties": {"next": {"$ref": "#"}}, "required": ["next"], "additionalProperties": false}
```

Pass it as a raw JSON schema alongside a brief prompt. Give `max_tokens` a value of 1,024 or more (`maxTokens` in Java and PHP, `MaxTokens` in C# and Go) so the token limit doesn't end things first. Choose a model later than Claude 5.5 that returns the target stop reason, `schema_enforcement_failed`.